Farid runs operations at a property-management firm on an Enterprise plan. A friend at another company showed him how she makes clickable mockups by describing them to Claude. Farid opens Artifacts in his own sidebar, looks under Make something new, and finds no such option there or anywhere else.

The feature is Claude Design, and on Team and Enterprise plans an owner of the organization turns it on. The setting is under Organization settings > Artifacts. If Farid is an owner, he goes there himself; otherwise he asks an owner to do it. Once it is on, he can open Artifacts, choose Design under Make something new, and describe the tenant-request screen he has in mind, or ask for a prototype in any conversation on the web or in the desktop app.